**Listing skill versions on Claude Platform on AWS: do I use a bearer token?**

*We use Claude Platform on AWS. I copied a curl command with `Authorization: Bearer` and `api.anthropic.com`. Is that what I should run to list a skill's versions?*

That command targets the Claude API directly. For Claude Platform on AWS, the List Skill Versions request goes to a regional AWS host, is signed with SigV4 through curl's `--aws-sigv4` option using your AWS credentials, and carries a workspace header:

```bash
curl https://aws-external-anthropic.$AWS_REGION.api.aws/v1/skills/$SKILL_ID/versions \
    -H 'anthropic-version: 2026-10-21' \
    --aws-sigv4 "aws:amz:$AWS_REGION:aws-external-anthropic" \
    --user "$AWS_ACCESS_KEY_ID:$AWS_SECRET_ACCESS_KEY" \
    -H "x-amz-security-token: $AWS_SESSION_TOKEN" \
    -H "anthropic-workspace-id: $ANTHROPIC_AWS_WORKSPACE_ID"
```

The region appears in both the hostname and the signing string. Your session token goes in `x-amz-security-token`, and the workspace ID in `anthropic-workspace-id`.